**Does Claude in the VS Code panel only see my errors right after it edits a file?**

Not anymore. Claude Code 2.1.285 added an on-demand diagnostics tool in VS Code, which lets Claude in the panel read the current errors and warnings from the Problems panel at any time, not only right after it edits a file. The same release added another VS Code feature for reloads. When a window reload interrupted a tab's last message and no reply will follow, the restored tab now shows a note under that message.